**The Connector Request object in the Claude API's Connectors API**

The Connectors API, which is in beta and limited to Claude Enterprise organizations, describes members' demand for a directory connector through an object called a Connector Request. When current members of an organization ask for the same connector from the connector directory, their requests are gathered into one `BetaConnectorRequest` object whose `type` is `"connector_request"`.

This object has no ID of its own. It is addressed by `directory_connector.id`, the ID of the connector's listing in the directory, which begins with `mcpd_`. Connector Request Blocks carry the same `directory_connector.id`. To read one Connector Request, pass that ID in the path of the Get Connector Request endpoint, sending the header `anthropic-beta: ce-connectors-2026-09-16`:

`GET /v1/organizations/connector_requests/{directory_connector_id}`

A sample 200 response has this shape:

```json
{
  "blocked": true,
  "connector_id": "connector_id",
  "created_at": "2019-12-27T18:11:19.117Z",
  "directory_connector": {
    "id": "id",
    "description": "description",
    "directory_url": "directory_url",
    "name": "name",
    "type": "directory_connector",
    "url": "url"
  },
  "latest_requested_at": "2019-12-27T18:11:19.117Z",
  "resolution_id": "resolution_id",
  "resolved_at": "2019-12-27T18:11:19.117Z",
  "resolved_by": {
    "email_address": "email_address",
    "name": "name",
    "type": "user_actor",
    "user_id": "user_id"
  },
  "status": "approved",
  "type": "connector_request"
}
```

The top level has no `id` field. It holds the boolean `blocked`, a `status` (here `"approved"`), three timestamps, `connector_id`, `resolution_id` and `type`, along with two nested objects. `directory_connector` describes the listing with its ID, name, description, `url` and `directory_url`, and has the type `"directory_connector"`. `resolved_by` has the type `"user_actor"` and gives a name, an email address and a `user_id`.